**Scheduling the follow-up batch**

A pipeline that collects batch results and waits until the next day to resubmit paused turns risks sending expired tokens. The clock has been running since each paused response completed, not since the Claude Message Batch ended, so less than the full period may be left. Create the new batch immediately after reading the results. Processing time in that new batch isn't a concern, because validity is required only at creation. The limit at work is the 24-hour lifetime of a resumption token in the Resumable Messages beta.